`cameraModeMirroring` is an option in the Zoom Apps Layers API that mirrors the user's video for self-view. It is available in camera mode, the mode that overlays content on the user's own camera feed, from v5.13.5 onward. It does not apply to immersive mode. The Zoom plugin's camera mode example sets it on a `drawParticipant` call, where `myUUID` is the user's own UUID and `rtWidth` and `rtHeight` are the virtual camera frame size:

```javascript
await zoomSdk.drawParticipant({
  participantUUID: myUUID,
  x: 0, y: 0,
  width: rtWidth, height: rtHeight,
  zIndex: 1,
  cameraModeMirroring: true  // v5.13.5+ — mirror for self-view
});
```